Vibe.co's listing on the Claude marketplace gives three example questions that an advertiser can put to Claude about streaming TV campaigns. The first is "How did my campaigns do last week, and what's driving my CPA?", where CPA means cost per acquisition. The second is "Which channels and creatives are bringing in the most purchases?" The third is "Which campaigns haven't spent in the last 7 days?" They appear under the line "Ask a question, get an answer."